1024 characters is a hard maximum set by the Agent Skills specification, and it applies to the text that tells an agent when to use a skill. The usual target is somewhere between a few sentences and a short paragraph. Too little text fails to cover what the skill is for, while too much adds up over many skills and bloats the agent's context. The field governed by this limit is `description`, in the frontmatter of `SKILL.md`.